A project coordinator opens the assembled protocol and sees that it is only about 900 lines long. He is unsure whether that is normal or whether something got lost. The clinical-trial-protocol skill from Anthropic's healthcare plugin (repository anthropics/healthcare) gives expected figures for its final file, `waypoints/protocol_complete.md`: a size of about 500KB-2MB, a length of about 5,000-15,000 lines, and all 12 sections, numbered 1-12. These ranges are approximate, and the skill checks size and line count as a way to ensure that all content was included when the parts were joined. A 900-line file falls far below the expected range, so the coordinator has good reason to confirm that all 12 section headers are present and nothing was cut off.